Mei has just joined a payments team. She asks her coding agent to tidy an odd-looking function, and it does so neatly, but a colleague tells her the oddity was deliberate and was settled in a ticket months ago. She asks why the agent missed it. The Claude marketplace listing for the Unblocked plugin gives a diagnosis. It argues that coding agents know the code but lack four things: why the code was written that way, which of two conflicting docs is current, what a ticket decided, and what production is doing right now. Mei's case involves the first and third. Unblocked calls this missing knowledge "organizational understanding" and says it supplies that understanding to agents by connecting context from a team's code, messaging platforms, issue trackers, documentation, and product and production data.